The cache read rate in Claude prompt caching depends on the model and is expressed as a percentage of that model's base input price:

- 2.5%: Claude Fable 5.2, Claude Mythos 5.2, Claude Fable 5.1, Claude Mythos 5.1
- 5%: Claude Opus 5.6, Claude Opus 5.5, Claude Sonnet 5.6, Claude Sonnet 5.5
- 10%: models outside those two groups, such as Claude Opus 4.7

For Claude Opus 4.7, 10% of the $5 base input price gives $0.50 per million tokens read from the cache.